An account executive is about to call a customer. A colleague edited the customer's record a few minutes ago, and he wonders whether asking Claude about it will reflect current data. His team lead has a related question: whether the access rules already set in their CRM, the system that stores customer records, still count when someone works through Claude.

The listing for the Clarify plugin in the Claude marketplace speaks to both points in one sentence: "Your Clarify data is retrieved in real-time, and permissions are respected." By the listing's account, data from the Clarify CRM is fetched in real time, which answers the account executive's concern about the recent edit. The statement that permissions are respected answers the team lead. Once Clarify is connected to Claude, the account executive asks about the customer in natural language.